`/v1/messages/count_tokens` is the Claude API endpoint that estimates how many input tokens a message contains before it is sent. Using it is free. It is still subject to a rate limit measured in requests per minute (RPM), and the size of that limit is set by your usage tier (Start, Build or Scale). If the tier's allowance is too small for your traffic, you can request higher limits.